`0.0.0.0` in `ip_address` means "no client address was recorded" on four memory activity types in the Claude Compliance API Activity Feed: `platform_memory_store_created`, `platform_memory_created`, `platform_memory_updated` and `platform_memory_deleted`. The value says nothing beyond that. It does not indicate that Anthropic performed the action, and it does not indicate that the user did.